**Q: I've scripted plenty of ESP32 flashes. Can't `esptool --before default_reset` drop a Cardputer into the bootloader so nobody has to press buttons?**

Not on these boards. According to the m5-onboard skill in Anthropic's cwc-makers plugin, native-USB ESP32-S3 boards (Cardputer, Cardputer-Adv and CoreS3) have no software path into download mode, the ROM bootloader state needed for flashing. The chip has no DTR/RTS bridge, so the user has to hold GPIO0 low across a reset pulse with the physical BtnG0 and BtnRST buttons.

The skill tells Claude not to automate this with `esptool --before default_reset` or with pyserial's DTR/RTS. Both are no-ops on native USB because the pins aren't wired to EN, and adding them only hides the real prompt to press the buttons.